**Turn spans and request spans in Claude Managed Agents tracing**

A turn span, named `anthropic.session.turn`, marks a single agent turn when a Claude Managed Agents session is traced with OpenTelemetry. A span is one step in a trace. Turn spans sit alongside request spans, because every Sessions API request gets a span too. When a request starts a turn, the turn span becomes a child of that request's span. The child's lifetime isn't bounded by its parent: after a `sessions.events.send` call, the turn can keep running once the request's server span has closed.